**Getting the EFS eligibility list without writing code**

*I'm in operations, not engineering, and nobody on my team can call the API right now. Can I export the list of eligible customers for Enterprise Frontier Safeguards from the web interface?*

The Claude Console has no download for the Enterprise Frontier Safeguards (EFS) eligibility list. The normal way to get it is through the API.

Since you can't use the API, ask your Anthropic account team for the list, and ask them for each new version as well. They send each version as a CSV file along with that version's ID.

One exception: if your customers apply to Anthropic directly for EFS, your platform doesn't get the list at all.